`modelOverrides` goes in a Claude Code settings file as a JSON object. Every key is an Anthropic model ID, and every value is the provider ID that Claude Code sends for that model. The example below maps Opus 4.7, Opus 4.6, and Sonnet 4.6 to three separate Amazon Bedrock application inference profile ARNs, so the two Opus versions reach different profiles:

```json
{
  "modelOverrides": {
    "claude-opus-4-7": "arn:aws:bedrock:us-east-2:123456789012:application-inference-profile/opus-prod",
    "claude-opus-4-6": "arn:aws:bedrock:us-east-2:123456789012:application-inference-profile/opus-46-prod",
    "claude-sonnet-4-6": "arn:aws:bedrock:us-east-2:123456789012:application-inference-profile/sonnet-prod"
  }
}
```